Opening hours at a language school have shifted for the new term, and the enrolment coordinator notices that the school's chatbot still gives prospective students the old times. He wants to ask the provider behind the bot to have it updated.

The school's bot is a Palmate project, so the Palmate plugin for Claude has a command for this situation:

```
/change-request
```

The command asks Palmate for a change to the user's bot or project. Such an ask is called a change request. The coordinator runs `/change-request` in Claude to ask Palmate for the corrected hours. What the command does is make a request to Palmate, and the plugin has a second command, `/request-status`, for checking the status of change requests afterwards.